**Controlling zoom in the computer toolset**

Zoom starts out enabled, like all other members, when a request to the Claude beta Messages API declares the computer tool family as a toolset. The setting that governs it is `configs.zoom.enabled`:

```json
"configs": {"zoom": {"enabled": true}}
```

`enable_zoom` has no place here, and neither does `display_number`, since both are single-tool options. The toolset entry is limited to three fields, `type`, `configs` and `cache_control`, and its type name is `BetaComputerToolset20260801`.